**Q: What format do the domains take in the web search allow and block lists for `anthropic_beta_agent`? Full URLs? Any limit?**

Use plain hostnames, not full URLs. In the Anthropic Terraform provider's `anthropic_beta_agent` resource, each entry in the `web_search` tool's `allowed_domains` or `blocked_domains` is a hostname such as "docs.example.com", written with no scheme and no port. An optional path suffix is accepted. Each list holds at most 64 entries. An empty list is rejected, so omit the field when you have no domains to list rather than setting it to `[]`. The two lists cannot be used together.

```terraform
allowed_domains = ["docs.example.com"]
```